**Q: Cleaning up our identity provider. Claude for Government Web is retired, so is its app entry safe to delete?**

Check before you touch it, because that application may still be handling sign-in. Look at the **Single sign-on** card on the Claude for Government Identity and access page, and note the card's **Redirect URI / ACS URL**. Then look for that value in the web app's application in your identity provider.

If the value appears there, Claude for Government signs people in through that application. Deleting it would stop single sign-on for everyone. Trimming its membership carries a risk too, since removing users from the application can stop single sign-on for those people.